Two to five genuine risks, rather than twelve padded entries, is the target Claude is given when it writes the risk portion of an AI impact assessment for in-house AI governance counsel. A listed risk has to describe something particular about how the assessed system is designed. That requirement matches the one applied by the PIA (privacy assessment) skill, and it appears in the aia-generation skill of the ai-governance-legal plugin in Anthropic's claude-for-legal repository.